Ten values are defined for `section`, the field that tells which group a control belongs to in Security posture results from Claude Platform's Compliance API:

- `identity_access`
- `data_privacy`
- `capabilities`
- `connectors_integrations`
- `chats_desktop_mdm`
- `cowork_admin_console`
- `cowork_desktop_mdm`
- `claude_code_admin_console`
- `claude_code_managed_settings`
- `healthy_adoption`

The list is open to additions. If a response contains a value outside it, client code should handle that value as a separate section of its own.